Three outcomes are handled when the partner-built Zoom plugin's Windows Meeting SDK example tests whether a local recording may begin with `CanStartRecording(false, 0)`. Success (`SDKERR_SUCCESS`) makes its `canStartRecording()` helper return true. An unexpected error is printed as "Cannot start recording: " with the error value, and the helper returns false. Missing permission (`SDKERR_NO_PERMISSION`) also returns false, but first sends a request to the meeting host through the recording controller's `RequestLocalRecordingPrivilege()`:

```cpp
} else if (err == SDKERR_NO_PERMISSION) {
    g_recordController->RequestLocalRecordingPrivilege();
    return false;
}
```